**`BetaWorkspace`: the return type of Get Workspace**

`BetaWorkspace` is the object that the beta Claude API endpoint Get Workspace (`GET /v1/organizations/workspaces/{workspace_id}`) returns. On success the endpoint responds with HTTP status 200 and a JSON body describing the requested Workspace. The body's `type` field holds the value `"workspace"`. An excerpt of an example response:

```json
{
  "id": "wrkspc_01AbCdEfGhJkLmNpQrStUvWx",
  "name": "Workspace Name",
  "type": "workspace"
}
```